**Worked example: a rebalance review with one system unconnected**

An advisor using Anthropic's Claude for Financial Advisors plugin in Claude Cowork wants to check a household's portfolio. The firm has connected Schwab and Black Diamond. It also uses Envestnet Tamarac, which is not connected.

1. The advisor runs `/portfolio-rebalance-review`. The plugin consists of Markdown and JSON instructions and stores no client data, so Claude pulls what it needs from the live connectors, its links to third-party systems.
2. Schwab can supply custodial data: accounts, balances, positions and their lots, transactions and alerts. Black Diamond brings portfolio, performance, holdings and rebalancing data. It lets advisors spot clients out of tolerance, surface tax loss harvesting opportunities, and generate client reports, tasks and rebalance sessions with their approval.
3. A connected Tamarac would bring portfolio and performance reporting, including reconciliation status. Since it is not connected, the skill falls back to paste or upload.
4. The skill reviews performance, drift against the IPS (investment policy statement) or model, and model mapping.
5. It drafts a tax-aware rebalance plan for the advisor to evaluate. Alternatives are available on request.
6. It also drafts a memo documenting the advisor's rationale.

A firm with other tools could run the same skill on other connectors. Addepar gives governed access to portfolio data, analytics and workflows across public and private markets, and Orion Advisor Solutions brings Orion Connect reporting along with client records from Redtail CRM.